Is a separate endpoint or an extra header needed to get a Claude Messages API reply as a stream of events? Neither is. Streaming and non-streaming calls both go to `https://api.anthropic.com/v1/messages`, and both send `Content-Type`, `x-api-key` and `anthropic-version`. Whether the reply comes back as a single JSON document or as Server-Sent Events (SSE) depends on one line of the request body, `"stream": true`.

```json
{
  "model": "claude-opus-5-6",
  "max_tokens": 64000,
  "stream": true,
  "messages": [{"role": "user", "content": "Describe a lighthouse"}]
}
```